**One reported cause may not be the only cause**

A Claude Messages API request can combine `thread` (message threads, beta) with more than one thing that threads can't handle, yet the resulting error points to just one. When given, the cause appears in the array `error.details.unsupported`, for example `["cache_control"]`. Taking that feature out addresses it, and omitting `thread` while sending the whole conversation is the other fix. Most such requests, with some exceptions, fail with status 400 and the code `thread_unsupported_request`.